An engineering director has ten minutes before deciding which model to ship. He asks which problems in his team's evaluation could change the decision and which can wait.

The eval-audit-and-sweep skill in Anthropic's cwc-workshops repository ("Picking the Right Model" workshop) tells Claude, in `audit.md`, to sort audit findings into two severity groups and lead with the first. That group holds things likely to make the numbers actively misleading: infrastructure errors scored as model failures, "no answer" conflated with "negative answer," ground truth (the expected answers) that the agent can reach, a non-deterministic judge, and retries folded into latency. The second group holds things that add noise or limit generality without flipping conclusions, such as a smallish dataset, a missing human baseline, or a saturated item or two. The director should read the first group before trusting the ranking.